**A general block list no longer fits a system message in C# SDK v13**

Assigning a `List<ContentBlockParam>` or a `List<BetaContentBlockParam>` as system message content stopped working in v13 of the Claude API C# SDK, the release line for API version `2026-10-21`. A plain string is still accepted. For blocks, change the element type: build a list of `TextBlockParam` for a standard system message, or a list of `SystemMessageContentBlock` for a beta one. The reason is that the system role now has dedicated content classes, `SystemMessageParamContent` and, in beta, `BetaSystemMessageParamContent`.